An operations engineer scripts workstation setup, and his script installs and updates Claude Code plugins. To spot machines where the plugin records are unreadable, he has been matching fragments of the human-readable error text, which differs from command to command.

Claude Code offers a steadier signal through the `--json` flag. When `installed_plugins.json`, the file that records installed plugins, holds a record the running version cannot read, `claude plugin install`, `claude plugin uninstall` and `claude plugin update` all refuse. Run with `--json`, each of the three prints a result line containing the same `message` along with `failureCode: "install_records_unreadable"`.

```shell
claude plugin update formatter@my-marketplace --json
```

His script can check `failureCode` for `install_records_unreadable` and log `message` for whoever follows up. The first fix on such a machine is updating Claude Code with `claude update`.